**Q: What dev tooling does `simple-chatapp` use to run its TypeScript and refresh the UI?**

Simple Chat App, the Claude Agent SDK demo in anthropics/claude-agent-sdk-demos, uses a different tool on each side. Frontend development runs on Vite, which provides hot reload, and the Vite dev server is available at http://localhost:5173. On the backend, tsx executes the TypeScript, which includes files such as `server/server.ts` and `server/ai-client.ts`. One command starts both the backend on http://localhost:3001 and the Vite dev server:

```bash
npm run dev
```

The project root holds `vite.config.ts` and `tsconfig.json` alongside `package.json`.